Fifty lines for the study rationale, 250 for the background and 100 for the risk/benefit assessment add up to the roughly 400 lines that Claude aims for when drafting a trial protocol's Introduction. Those three parts are numbered 2.1, 2.2 and 2.3 within protocol Section 2. The length targets come from Step 2, Clinical Protocol Foundation, of the clinical-trial-protocol skill, which Anthropic ships in its healthcare plugin (GitHub repository anthropics/healthcare).